**Getting seats back after a hiring round falls through**

Imagine several candidates were invited to a Claude Enterprise organization and none of them joined. If the plan draws on a finite pool of seats, every one of those unanswered invitations is occupying a seat. You can withdraw them through the Admin API or wait for them to expire; both release the seat. Plans that have no seat pool lose nothing to invites. The invites to look for are those marked `pending`.